Enterprise Grid inheritance in the Claude Tag API (beta, Claude Enterprise organizations only) covers a single setting, `enabled`, which says whether Claude is on. It applies when a Slack channel is also set up under another workspace of its Grid. If neither the channel nor its own workspace sets `enabled`, a `true` stored for the channel under that other workspace overrides the organization's Slack defaults, and a read with inherited values returns it. The result has a blind spot: in channels shared across workspaces, Claude might follow the Slack defaults alone, which no response reveals.